`tool_use`, as a `stop_reason` in the Claude Messages API, hands work to your application: Claude is calling a tool that your code must run. Walk through `response.content`, run each `tool_use` block using its `name` and `input`, and return the result to Claude. When a request enables Resumable Messages (beta), the calls can sit in earlier responses of the turn, and that feature's steps apply. In the Python SDK, given a `response`:

```python
def execute_tool(name, tool_input):
    return f"Weather in {tool_input.get('location', 'unknown')}: 72°F"

if response.stop_reason == "tool_use":
    for block in response.content:
        if block.type == "tool_use":
            result = execute_tool(block.name, block.input)
            # Return result to Claude for final response
```